Your application needs to recognize which blocks in a Claude Messages API response are requests for browser actions. Take this one from `claude-opus-5-6`:

```json
{
  "type": "tool_use",
  "id": "toolu_01NRLabsLyVHZPKxbKvkfSMn",
  "name": "navigate",
  "toolset_name": "browser",
  "input": { "url": "https://example.com/docs" }
}
```

The action to perform, `navigate`, sits in `name`. One or more blocks of this shape may arrive together, in a response whose `stop_reason` is `"tool_use"`. The field that marks each as a member call of the browser use tool is `toolset_name`, set to `"browser"`.